**Q: Need one Claude Code policy: official plugins plus ours, two of our plugins always on, no loading plugins with `--plugin-dir`. Example?**

Put this in Claude Code managed settings, your organization's policy file or server-delivered policy:

```json
{
  "strictKnownMarketplaces": [
    { "source": "github", "repo": "anthropics/claude-plugins-official" },
    { "source": "github", "repo": "your-org/*" },
    { "source": "skills-dir" }
  ],
  "extraKnownMarketplaces": {
    "claude-plugins-official": {
      "source": { "source": "github", "repo": "anthropics/claude-plugins-official" }
    },
    "your-marketplace": {
      "source": { "source": "github", "repo": "your-org/your-marketplace" },
      "autoUpdate": true
    }
  },
  "enabledPlugins": {
    "code-formatter@your-marketplace": true,
    "deploy-helper@your-marketplace": true
  },
  "disableSideloadFlags": true
}
```

`strictKnownMarketplaces` is the allowlist of marketplace sources, and `extraKnownMarketplaces` registers both marketplaces on each machine. `enabledPlugins` force-enables `code-formatter` and `deploy-helper`, while `disableSideloadFlags` rejects `--plugin-dir`. The `your-org/*` owner wildcard, which matches every repository under that GitHub owner, requires Claude Code v2.1.223 or later.